An amateur astronomy network reruns its telescope-log summarizer after any failure, up to five times, without asking what went wrong. The maintainer would rather see the cause before spending more.

The summarizer is a dynamic workflow run in Claude Managed Agents (beta), a run the agent starts for work with many pieces. When such a run ends in an error, `result.error.type` gives the cause:

| Value | Cause |
|---|---|
| `thread_limit_error` | The run went over the server's limit on threads over its life. |
| `timeout_error` | The run outlived its lifetime, 24 hours by default. |
| `unknown_error` | After the start, it went over one of the server's other workflow limits. |
| `program_error` | The workflow broke a rule for workflows that is not a limit. |

Both `unknown_error` and `program_error` come after a `workflow_run.error` event, so the maintainer's log should keep that event beside the result.